**Q: If I give the Claude iPhone app access to location, Calendar, and Reminders, is it pulling in everything all the time?**

Claude for iOS accesses only the data necessary for each specific request. It uses your current location only when location is relevant to what you asked, as with "What's nearby for dinner?" From your calendar it reads event details to check availability and to create or modify events. In Reminders it works with existing lists and items so that it can add or manage tasks. Some limits apply: members of Team or Enterprise plans can't access the location tool at this time, editing a calendar event depends on your ownership of it, and Claude cannot create or edit reminder lists themselves, only items within existing lists.